A research assistant would like his desktop agent to write notes to a file and then process that file with a script, and he wonders where such files end up. The computer-use-best-practices demo in anthropics/claude-quickstarts handles this with `enable_editor_tool`, which is `true` by default.

The setting adds a tool named `editor` with four operations: view, create, str_replace and insert. That tool is confined to the scratch directory belonging to the current run. The demo's bash and python tools share the same workspace, so his notes and his script work from one place. Leaving the setting on also adds the TODO.md guidance to the system prompt.

If he later wants a run without the editor, he can override the field from the shell:

```bash
CU_ENABLE_EDITOR_TOOL=false python -m computer_use "open Notes and type hello"
```